**Why is `err.status` sometimes undefined in the Anthropic TypeScript SDK?**

*My catch block logs the HTTP status of failed Claude API calls. Usually I get a number, but now and then it's `undefined`. I thought every API error had a status.*

Only errors that come with a response have one. The SDK, `@anthropic-ai/sdk`, throws a subclass of `Anthropic.APIError` in two situations: the API answered with a 4xx or 5xx response, or the SDK couldn't connect to the API.

The error's `status` property holds the response's status, and `headers` holds the response's headers. If no response arrived, both properties are `undefined`. Read headers with optional chaining so that the lookup survives that case. Here, `err` is the caught error:

```typescript
err.headers?.get("retry-after")
```